**How to fit the Litigation Legal plugin to your practice**

Litigation Legal, a plugin in the Claude marketplace, manages the matters, deadlines, holds, demands and outside counsel that make up a litigation portfolio. Its listing says that it adjusts to in-house, firm or solo litigation work. Two included items handle that adjustment: `cold-start-interview` and `customize`.

**1. Run the cold-start interview.** The listing calls `cold-start-interview` the "house cold-start" for the plugin. The interview branches on two things:

- Role: in-house, firm associate, or solo.
- Side: plaintiff, defense, or both.

Along the way it captures your risk calibration, your landscape and your house style.

**2. Use `customize` for single changes.** When one detail of your litigation practice profile needs to change, you do not have to repeat the entire interview. The `customize` item provides guided customization of that profile. Practice role is one setting you can adjust with it, and side is another, offered as plaintiff, defense or mixed.

**Example.** A solo practitioner who handles only defense work would follow the solo and defense branches of `cold-start-interview`. If she later begins taking plaintiff work as well, she can use `customize` to set her side to mixed and skip a second full interview.

The two items word the combined option differently: the interview lists it as "both", while `customize` lists it as "mixed".